**Sessions stuck on "Please tell me who you are"**

Every Claude session on Oluwaseun's new container image edits files correctly and then stalls, because `git commit` fails with `Please tell me who you are`.

The image has no git identity. A Claude Code self-hosted runner, which runs cloud sessions inside your network (public beta on Team and Enterprise plans), doesn't configure one by default, and sessions can't make progress without it. One option is the `--configure-git` flag. Oluwaseun prefers to ship the config in the image, set system-wide so it applies whichever user the runner process runs as:

```dockerfile
RUN git config --system user.name "Claude" && \
    git config --system user.email "noreply@anthropic.com"
```

He can substitute his company's bot name and email, since the runner doesn't override these values.